**Finding tasks that deserve selective higher effort**

A Claude API workload can pay for higher effort selectively in two ways: run everything at a low setting and retry only the failures at a higher one, or raise effort just for the user turns that need it. Deciding where these levers apply starts from measurement. The tasks whose outcome changed between settings during an effort sweep are the ones to consider, and a sweep result containing such tasks is known as a mixed curve.